Omitting the `compaction` block from a later request is an on-demand compaction mistake that the Claude API may not report. The block is the signed summary returned under the `compact-2026-09-04` beta, and without it Claude gets no summary. Models with preserved thinking lose more: thinking generated since the history was swapped for the block is invalidated, and so is earlier thinking, unless the request resends the full history. The block belongs first in `messages` on every request after the swap.